Two runs of the same report, a day apart, disagree about what a museum's curators spent on Claude Enterprise over identical dates. The developer suspects a bug in his week-over-week comparison, but the Usage and Cost Analytics API doesn't treat recent figures as final. Cost for recent days can still change, and the last day of the range might be partial.

To leave that last day out, he sets both `starting_at` and `ending_at` 1 day earlier. A range of June 9 to June 23 becomes this in the Python SDK:

```python
client = anthropic.Anthropic()

cost_rows = client.beta.organization.analytics.cost.list(
    starting_at="2026-06-08T00:00:00Z",
    ending_at="2026-06-22T00:00:00Z",
    time_bucket_width="1d",
    actor_types=["user_actor"],
    group_by=["actor"],
    limit=1000,
)
```

Moving both dates keeps the window 2 weeks long, so the recent 7 days and the prior 7 days remain comparable.